# Questions and Answers: Exposure of MCP Task Results

The answers below follow SEP-1686 (Tasks), the Model Context Protocol proposal created 2025-10-20 that documents the experimental tasks feature of the `2025-11-25` specification. It is a historical record, and the draft specification places tasks in the `io.modelcontextprotocol/tasks` extension. A requestor starts a task, and a receiver runs it and stores the result.

**Can another party read a task's result just by knowing its ID?**
It may be possible. If the receiver does not bind tasks to a session or an authentication context, results may be accessible to any requestor that can guess the task ID. Receivers in that position SHOULD clearly document the limitation.

**Why does retention matter for security?**
A stored result can outlast the execution time of the request that produced it. The proposal flags this with a warning: when an operation is sensitive, the requestor should carefully consider what extended retention implies. Retrieving results promptly and requesting a shorter `keepAlive`, the retention period in milliseconds after completion, are the two options that the warning names.

**Should attempts to fetch results be throttled?**
Yes. Receivers SHOULD apply rate limiting to task result retrieval attempts.

**Which other task operations should be rate-limited?**
Three more are listed. Limits on task creation guard against resource exhaustion. Limits on status polling and on listing requests guard against denial of service.

**Are these protections mandatory?**
Rate limiting and documenting the absence of binding are SHOULD-level recommendations for receivers. The retention advice is a warning addressed to requestors. A requestor therefore cannot assume that every receiver scopes task IDs.